A translation service mounts one large glossary into every job that its agent runs. Its developer notices that the glossary has a different ID in each session than the one returned at upload, and worries that each job is using up storage allowance with a duplicate.

This is expected in Claude Managed Agents (beta). Mounting an uploaded file, which means placing it in a session's sandbox through the `resources` array, creates a new `file_id` that refers to the instance of the file in that session. The field appears as `fileId` in Java, `fileID` in PHP, and `FileID` in C# and Go.

The storage concern does not apply: these session copies are not counted against the Files API storage limits. The service can upload the glossary and pass its `file_id` when creating sessions without the per-session copies adding to the counted total.